Agreement among reviewers means little if one could read another's verdict first. Suppose a dynamic workflow in Claude Managed Agents (beta) assigns two agents to rate the same translations separately, and each writes its ratings to a file. Unless their prompts tell them to stay out of each other's files, nothing in the setup separates those files. The cause is the shared container: every thread of a workflow run works in the session's container and file system.